**Rule of thumb for automatic vs. explicit caching?**

*Reviewing a design that uses the Claude Messages API. Need a quick criterion.*

Two situations call for explicit cache breakpoints, where `cache_control` sits on individual content blocks. The first is a prompt whose sections change at different frequencies and should be cached separately, such as long-lived instructions followed by background material that is replaced more often. The second is any need for fine-grained control over exactly which content ends up cached.

Automatic caching, a single top-level `cache_control` field, leaves placement to the system, which selects the last cacheable block. It is the best fit for multi-turn conversations with a growing history. On Amazon Bedrock (`bedrock-runtime`) there is no choice to make, since automatic caching is unavailable and only explicit breakpoints work.